Noisy tool results clutter Lena's log-analysis agent, which uses MCP tools alongside others such as Bash. She wants to tidy each result after the tool runs, and autocomplete offers her two similar field names.

In the Python Agent SDK (`claude-agent-sdk`), a `PostToolUse` hook returns a `PostToolUseHookSpecificOutput` under `hookSpecificOutput`, with `hookEventName` set to `"PostToolUse"`. Its optional fields are `additionalContext`, `updatedToolOutput` and `updatedMCPToolOutput`. The last works for MCP tools only, so `updatedToolOutput`, which works for all tools, is the one to prefer. The hook finds the original result in the input field `tool_response`.

```python
from typing import Any
from claude_agent_sdk import HookContext


def tidy(response: Any) -> Any:
    return response  # Lena's cleanup logic goes here


async def clean_output(
    input_data: dict[str, Any], tool_use_id: str | None, context: HookContext
) -> dict[str, Any]:
    return {"hookSpecificOutput": {
        "hookEventName": "PostToolUse",
        "updatedToolOutput": tidy(input_data["tool_response"]),
    }}
```